Catching the errors that self-verification misses in IMO, Putnam, USAMO and AIME solutions is the stated purpose of a skill in Anthropic's anthropics/claude-plugins-official repository. Its solvers reason with no tools, and a separate verifier starting from a fresh context tries to break each proof using particular failure patterns, not a general instruction to "check logic". Confidence is calibrated, so an unproven result is reported as "no confident solution". A clean PDF follows only after verification passes and only when LaTeX is available. This is version 0.1.0 of the math-olympiad skill, shipped in the math-olympiad plugin.